A mismatch notice with no kind, no pattern and no changed path is what the Claude API gives for a thinking block that some other organization created. Those details are disclosed only for blocks made by your own organization. If you are testing preserved thinking with a transcript that originated elsewhere, find the edit by diffing your consecutive requests. The notice is the response header `anthropic-thinking-prefix-mismatch`, which is unpublished and should never be something your code depends on.